The owner of a yoga studio wants to coax lapsed customers back with an email, but she has little time to lay one out, and it has to look like the studio's other mailings.

She can hand the first version to the Campaign Monitor plugin for Claude with a request like "Draft a win-back email for inactive subscribers in our brand." The plugin builds the email using her brand colours and fonts, and it sets both the subject line and the preview text. The finished email is saved as a draft in Campaign Monitor, the marketing platform she uses for creating, sending and measuring campaigns. Reviewing and sending happen there, by her; the connector itself can't send or schedule campaigns.